**Q: Am I right that the "most relevant sentence" prompt helped Claude 2.1 with ordinary document sentences too, and not only planted ones?**

Yes. Anthropic reported in December 2023 that starting Claude 2.1's response with "Here is the most relevant sentence in the context:" also improved performance on single-sentence answers that were not out of place. Its demonstration was the Yahoo/Viaweb example, in which Claude 2.1 was asked "What did the author do a few hours before the Yahoo acquisition was announced?" and the answer was a line already present in Paul Graham's essay about Viaweb. On that example, the revised prompt achieved 90-95% accuracy.